How long can each part of an Agent Skill's main file be? There are three answers. The Skill's identifier stops at 64 characters. The text that describes the Skill stops at 1,024 characters. The instructions that Claude reads once the Skill becomes relevant work best at fewer than 500 lines. In `SKILL.md` terms, the first figure is the maximum for the frontmatter field `name`, the second is the maximum for the frontmatter field `description`, and the third is the recommended length of the file's body.